**Briefing: Claude Plugins for Law Schools and Clinics**

Among the plugins for legal professionals in Anthropic's *Claude for the legal industry* guide, two are built around teaching, and both address how much of the work the student does.

**Law Student.** This plugin offers Socratic drilling that won't give the student the answer, on the stated ground that the point is learning. Its coverage includes case briefing, outlining, IRAC grading (IRAC being the issue, rule, application, conclusion structure for legal analysis) and bar prep with jurisdiction distinctions.

**Legal Clinic.** Built within ABA Formal Op. 512, this plugin handles client intake, deadline tracking, case memos and supervisor review queues. Supervisors control a "pedagogy dial," set separately for each practice area, that decides how much the plugin does versus how much the student does.

**Adding community skills.** A program that wants skills built by others can turn to Legal Builder Hub, which Anthropic calls "the trust layer for the open legal skills ecosystem." Skills are reusable workflows that teach Claude a specific task. The plugin finds, reviews, installs and updates community-built legal skills from registries like Lawvable, and on every install it applies a security review, a license gate and a freshness check.

**Where they run.** According to the guide, each role can run as a plugin in Claude Cowork, Anthropic's desktop application for multi-step work, and in the Microsoft 365 add-ins, for desktop use with a human in the loop. The agent's outputs are reviewed and approved by lawyers, who stay in the workflow, before anything moves downstream.